Someone who wants an AI assistant to handle everyday business operations from requests in natural language can find a connector for that purpose in the Claude marketplace. It is listed there as Zoho Solo and described under two names, the Zoho Solo MCP Server and the Zoho Solo MCP connector. An "Add to Claude" option on the page is the way to bring it into Claude.